Twenty-four hours is the deadline for telling the trial sponsor about an unanticipated problem, an unexpected and possibly research-related event that suggests greater risk than previously recognized. The window for the institutional review board (IRB) is whatever that board specifies, usually 5-10 days, and the decision on whether the FDA must be informed rests with the sponsor. Protocols generated by the clinical-trial-protocol skill from anthropics/healthcare on GitHub state these reporting rules in Section 8.4.